A warehouse-inventory product has services in several languages, and each one carries its own hand-written loop that copies cursors between calls to list Claude Managed Agents sessions (the Sessions API is in beta).

The Claude client SDKs replace those loops with an auto-paginating iterator that follows `next_page`, the cursor for the next page of results. Each of these walks every session:

```
Python:      for session in client.beta.sessions.list()
TypeScript:  for await (const session of client.beta.sessions.list())
Go:          client.Beta.Sessions.ListAutoPaging()
Java:        client.beta().sessions().list().autoPager()
C#:          (await client.Beta.Sessions.List()).Paginate()
PHP:         $client->beta->sessions->list()->pagingEachItem()
Ruby:        client.beta.sessions.list.auto_paging_each
```

SDK auto-pagination is forward-only. A screen that needs to go back a page must read `prev_page`, the previous page's cursor, from the `GET /v1/sessions` response and pass it as the `page` parameter itself.